The `anthropic-beta: ce-plugins-2026-09-01` header is accepted by the Update Plugin endpoint of the Claude Enterprise Plugins API, but it is not required. A request to `POST /v1/organizations/plugins/{plugin_id}` that leaves it out must send the `anthropic-version` header. In curl, such a request can carry the version header like this:

```bash
-H 'anthropic-version: 2026-10-21'
```